**`directory_connector_id`**

`directory_connector_id` is the string path parameter of the Claude API's Get Connector Request endpoint:

```
GET /v1/organizations/connector_requests/{directory_connector_id}
```

It holds the ID of the connector's listing in the connector directory, and such IDs begin with the prefix `mcpd_`. The value is identical to `directory_connector.id` as it appears on Connector Requests and on Connector Request Blocks. The endpoint is in the Connectors API, which is in beta and restricted to Claude Enterprise organizations.